On weak cellular connections, a field-service app for elevator technicians sends a slim history without Claude's older reasoning. When the phone finds Wi-Fi again, it restores the full history, assuming that more context can only help.

Under preserved thinking on the Claude API, that restore does damage. Replayed `thinking` blocks are verified against what came before them when they were produced. Leaving out the oldest blocks is allowed, but putting a removed block back invalidates the thinking blocks produced while it was gone. In this app, those are the blocks Claude generated during the slim, low-bandwidth stretch.

The fix is to make removal permanent. Once the app has dropped a thinking block and the conversation has continued, it marks that block as gone in its own store and never sends it again, whatever the connection quality.